**Showing Claude a PNG in an open session**

To ask Claude about a PNG file during a Claude Agent SDK streaming input session, encode the file as base64 and place it beside the question. A Python async generator, passed to `client.query()` on a `ClaudeSDKClient`, does it this way:

```python
import base64
from pathlib import Path

async def image_message():
    image_data = base64.b64encode(Path("diagram.png").read_bytes()).decode()
    yield {
        "type": "user",
        "message": {
            "role": "user",
            "content": [
                {"type": "text", "text": "Describe this image in one sentence."},
                {
                    "type": "image",
                    "source": {
                        "type": "base64",
                        "media_type": "image/png",
                        "data": image_data,
                    },
                },
            ],
        },
    }
```

TypeScript gets the same string from `image.toString("base64")` after `readFile`. The entry with type `image` in the `content` array is the image block.